After a timing bug in token checks, Yuki decided that a plain `===` comparison of tokens must never land in her repository again. She wrote the rule down for the reviewer that watches her Claude Code sessions and assumed that such edits would now be rejected.

Her rule lives in the guidance file of the security-guidance plugin, `.claude/claude-security-guidance.md`:

```markdown
- Use `crypto.timingSafeEqual` for token comparison instead of `===`.
```

Rules in that file are guidance for the plugin's model-backed reviewer, not deterministic guardrails. A violation surfaces as a finding for Claude to fix, but the plugin does not block the write, and it does not guarantee that every violation is caught. Because Yuki needs hard enforcement, she keeps the rule in the guidance file and pairs the plugin with a hook that blocks the edit or with a CI check.